**How to run the 5-Minute Final Review**

The earnings-analysis skill, part of the earnings-reviewer plugin in Anthropic's anthropics/financial-services repository, ends its quality process with a quick pass called the "5-Minute Final Review". It is run on a finished earnings update, a report on a company's quarterly results, before the report goes to the user. Work through its eight items in order.

1. **Page 1.** Confirm that the rating is clear, the price target is updated and the key takeaways are compelling.
2. **Numbers.** Compare the reported results with the company's press release. They must match exactly.
3. **Citations.** Spot check 3-4 figures or tables and see that each has a source with a clickable hyperlink.
4. **Estimates.** Make sure old vs. new estimates are clearly shown and the changes are explained.
5. **Charts.** Verify that all 8-12 are embedded, numbered and captioned.
6. **Length.** Count the pages. The target is 8-12, "not 6, not 15".
7. **Hyperlinks.** Test 3-4 links with Ctrl+Click to see that they work.
8. **Timeliness.** Ask whether the report is being published within 48 hours of earnings.

When every item checks out, the report is ready for delivery.

The last item echoes the skill's longer timeliness checklist, which sets the publication window at 24-48 hours after the earnings release. That checklist also covers the late case: a report that comes out more than 48 hours after the release should be acknowledged as a "delayed reaction".